# Keep Auto mode on or turn it off? A decision guide for Microsoft Foundry administrators

Claude Desktop on 3P is Claude Desktop connected to a third-party inference provider, here Microsoft Foundry. Its Auto mode depends on a safety review that blocks actions judged risky. Sessions request that review from the model provider, and each such request tells the provider about the session, with details like folder paths and a user name. Claude Code's built-in safety check, which covers actions that the provider doesn't review, ends on February 16, 2027, at 10 AM Pacific Time. Two questions settle whether **Allow Auto mode** (`autoModeEnabled`) should stay on.

**1. Does the provider review actions for every model that your users need?** If it doesn't by the time the built-in check ends, turn off **Allow Auto mode**. With Auto mode left on, an action that needs a review and gets none would wait for a user's approval or not run.

**2. Do you rely on `CLAUDE_CODE_AUTO_MODE_SERVER` set to `0` to stop Code sessions from sending session details to the provider?** The variable no longer does that after the check ends, since sessions ask for the provider's review even when its value is `0`. Turn off **Allow Auto mode** before the end date.

If the provider reviews your models and you don't depend on the variable, keep Auto mode on and update every device to Claude Desktop 19.9903.1 or later before the check ends.

Turning the setting off removes Auto mode from the Claude tab and the Code tab. The change reaches each user only after that user quits and reopens Claude Desktop.